While retiring an old integration, an infrastructure administrator named Greg disconnects a cloud role from Claude in Slack. He wants to know when access really ends, and he looks for a button to cancel credentials already handed out.

In Claude Tag's Federated agent access, Claude proves who it is with an identity token that lasts 10 minutes. Tokens can't be revoked before they expire, so no such button exists.

Removal timing depends on the connection type. Claude stops using a removed gateway at once, and a removed cloud role or authorization server within about a minute (current behavior, may change). A token issued before the removal stays valid until it expires. Greg should expect Claude to stop using the role within about a minute, and treat a token issued just before the removal as valid for up to 10 minutes.